**Q: Reviewing a Claude migration plan. The author set the eval pass mark above our old model's average, though the goal is only lower cost. Too strict?**

It's defensible, and one measured migration did exactly that. A single-repeat score at or just under the baseline mean is as likely to be below baseline as at it, so it can't show parity. Registering the quality floor above the mean keeps such a result from counting as a pass. The baseline's best repeat is one example of a suitable floor. As a reviewer, check two things: that the floor was fixed before round 1 of the cost-reduction search, and that its rationale is written down. The one to reject is a floor taken from the baseline mean after the results are in.